**Project deleted, yet Get chat messages still answers**

*Did my delete fail? We had upgraded a classic project to the new projects experience, I deleted it with the Compliance API, and one of the old chats still returns messages.*

This is expected and doesn't indicate a failure. A chat from an upgraded classic project can continue in a session in the cloud, and Delete project can delete that session. The chat itself stays, so Get chat messages keeps returning its messages. It can, however, stop taking new messages and lose content that only its session held.

To remove the chat, use Delete chat. It's permanent and needs the `delete:compliance_user_data` scope on your Claude Enterprise Compliance Access Key:

```bash
curl --fail-with-body -sS -X DELETE \
  "https://api.anthropic.com/v1/compliance/apps/chats/claude_chat_01H5CWunD7RpVJ5bHa8RCkja" \
  -H "x-api-key: $ANTHROPIC_COMPLIANCE_ACCESS_KEY" \
  -H "anthropic-version: 2026-10-21"
```